# Worked example: first questions for a Zoom web join failure

Suppose a developer reports that users of a web app built on the Zoom Meeting SDK cannot join meetings. The Zoom plugin for Claude, a partner-built plugin in Anthropic's knowledge-work-plugins repository, has a reference on join timeouts and browser restrictions that lists five quick things to ask. Here they are with answers invented for illustration.

1. *Which browser and operating system?* The developer names both.
2. *Is the user behind a corporate proxy, VPN or firewall?* Yes, the user is on a company VPN.
3. *Does the problem reproduce on a clean network, such as a mobile hotspot?* Nobody has tried.
4. *Are any ad blockers or privacy tools enabled?* One ad blocker is running.
5. *Client View or Component View?* The developer says the app installed the SDK from npm and uses `ZoomMtgEmbedded`.

The last answer identifies Component View, which the reference pairs with npm and `ZoomMtgEmbedded`. Had the app loaded the SDK from a CDN and used `ZoomMtg`, it would be Client View.

Answers three and four lead straight to the first two debug steps in the reference. Step one is to retry from another network, a hotspot being the suggested choice, so that a policy block can be isolated quickly. Since this user is on a VPN and has not yet tested elsewhere, that test is still open. Step two is to disable ad blockers and privacy extensions for the site, which here means switching off the one blocker that the user reported and attempting the join again.